**Did any skeptics of Syracuse University's AI rollout change their minds?**

At least one did, by Jeff Rubin's account. Rubin, who led the rollout of Claude as Syracuse University's Senior Vice President and Chief Digital Officer, told Anthropic in a customer Q&A about one of the effort's biggest detractors. She had worried that it would ruin education, yet she later sent a note saying she was excited about the future. Rubin offered his own reading of the change: "I think it's because she was heard." He also said she realized the effort was as much about educating her as it was about educating the students.